**What should an Electron app do when Zoom Meeting SDK authentication comes back with an error?**

Fail fast and show actionable logs. That is the guardrail in the Meeting SDK Electron authentication pattern of the partner-built Zoom plugin, in Anthropic's knowledge-work-plugins repository: "Fail fast on auth callback errors and show actionable logs." The auth callback is how the app learns the result after it sends the SDK JWT (JSON Web Token) to the auth module. In this pattern, the app continues to joining or starting the meeting only after that callback reports success. When the callback reports an error, the app should stop promptly and show logs that someone can act on.